# Design note: checkpoints for rolling out EFS storage on Amazon S3

This note sets four checkpoints for a team adopting customer-owned storage under Enterprise Frontier Safeguards (EFS, in beta), where Sealed Safety Data is stored in an S3 bucket in the team's own AWS account. The team works mainly in the Claude Console.

**Checkpoint 1: the inputs are settled.** After **Amazon S3** is selected, the **Connect storage** dialog asks for an AWS account ID, an AWS region and a **New bucket name**. The team picks a fresh name, since reusing the name of a bucket it already owns is ruled out.

**Checkpoint 2: the setup passes.** The resources are built with one of the choices in **Create in AWS**, namely **CloudFormation**, **Terraform** or **Your own tooling**. The gate is **Test setup**, where Anthropic checks the bucket, its key and the roles for Sealed Safety Data and reports any items to fix.

**Checkpoint 3: review has moved to the team.** Saving a workspace with the bucket selected turns Anthropic Human Review off, with a delay of as much as 2 hours. The gate is the value **My organization** under **Case review by** in the workspace's side panel on the **Workspaces** page. If it is absent, someone clicks **Save** again on the **Data retention** page, changes or not. If that isn't possible or doesn't help, the Anthropic account team is contacted before real traffic starts.

**Checkpoint 4: any later bucket change keeps its order.** For a move through the Admin API, the new bucket is registered and activated, then attached by its ID, with `transcripts_storage` updated in the same request if it names the old bucket. The old bucket is never detached first, because new Sealed Safety Data could then go to Anthropic-managed storage.